**Graders are required in every eval case**

A grader is a pass/fail check on what Claude produced during a Claude Code plugin eval run, and each case needs at least one. You can supply it in either of two places: a Markdown file at `graders/<name>.md` inside the case directory, or a `graders:` entry in the case's `case.yaml`. When `claude plugin eval` meets a case that has neither, the case fails to load.